**`Marketplace source '<source>' is blocked by enterprise policy`**

Claude Code prints this line when it refuses `/plugin marketplace add`, `update`, or a plugin install. A marketplace is a catalog that Claude Code installs plugins from. The cause is that an administrator set `blockedMarketplaces` or `strictKnownMarketplaces` in the organization's managed settings, and the source named in the message isn't permitted. Ask the administrator to allow that source, or add one of the allowed sources that the message lists.